**Q: In a Cowork cloud session, my `PermissionRequest` hook allows the call and also includes a `setMode` update. I gather the mode change gets ignored but the approval itself goes through. Is that how it works?**

A: Yes. Claude Code 2.1.300 changed `PermissionRequest` hooks in Cowork cloud sessions so that a `setMode` update inside a hook's allow is ignored. The rest of the approval still applies, so only the `setMode` part is discarded and the hook's allow is otherwise honored. The changelog scopes this change to Cowork cloud sessions and to `PermissionRequest` hooks.